To keep requests small, the developer of a podcast transcription bot plans to list an extra tool only while a long job is in progress and drop it afterward.

That plan doesn't suit the wait tool, which lets Claude wait for results of async tool calls on the Claude API (on models that support async tools). Add it to `tools` on the conversation's first request and keep it on every later request that sends `tools`:

```json
{ "type": "wait_20261101", "name": "wait", "max_wait_seconds": 600 }
```

Adding the entry later changes `tools`, which affects prompt caching and preserved thinking. Dropping it is also ruled out. A request must have the entry whenever its `messages` contain a running result (`"status": "running"`) or a late result (one sent after a call's first result). This holds even after every transcription call has ended.